While reviewing a contribution to anthropics/claude-quickstarts, a volunteer notices that the author labeled the project's Managed Agent with capital letters and an underscore. The code runs without complaint, and the author also copied the label onto every session. The reviewer wants to know whether either choice matters.

The label is the `metadata.anthropic_cookbook` tag, set to `claude-quickstarts/<quickstart-directory>` (for example `claude-quickstarts/chat-sdk`), which lets the maintainers see which quickstarts people run. According to the repository's CLAUDE.md guide, it should use lowercase letters, digits and hyphens only. A value in any other shape is ignored for attribution, and no error appears to warn anyone, so the clean run proves nothing. The capitals and underscore must go.

The copies on sessions are unnecessary. Sessions inherit the tag from their agent, so session metadata needs nothing.